**`cyber` or `bio` in a log is not proof of misuse**

`cyber` and `bio` refusals from Claude Fable 5.2 record that a safety classifier declined a request, not that the sender meant harm. The categories exist for requests that could enable cyber or biological harm, yet benign cybersecurity work and benign life sciences work can trigger them too. Anthropic runs two programs for this situation. The Cyber Verification Program is for organizations whose legitimate security work gets blocked, and the Life Sciences Verification Program is for life sciences work on the Claude API.